# Four Mistaken Assumptions About Managed Agents Requests

These corrections apply to Claude Managed Agents called with cURL under the beta header `managed-agents-2026-04-01`.

**"One request can describe the agent and the repository."** Two requests are needed, in order. For a code-reviewing agent, `name`, `model`, `system` and `tools` belong in `POST /v1/agents`. The follow-up `POST /v1/sessions` carries `agent`, `environment_id`, `async_tools`, `title` and `resources`. A session can override `model`, `system` or `tools` for itself only through the `agent_with_overrides` form of `agent`, and the agent must still exist first.

**"`permission_policy` goes in the same spot on every tool."** Placement depends on the kind of entry. The built-in toolset wraps it:

```json
{ "type": "agent_toolset_20260401",
  "default_config": { "permission_policy": { "type": "auto" } } }
```

An entry with `"type": "custom"` has `"permission_policy": { "type": "auto" }` directly among its own fields. The `auto` policy does not mean every call runs unattended, because a call can pause for your approval. On an unwatched run the answer is `deny`, and answering `allow` to all paused calls is never right.

**"The branch is a plain string on the repository entry."** The branch is set by an object named `checkout` inside the `github_repository` resource:

```json
"checkout": { "type": "branch", "name": "feature-branch" }
```

**"Work paused at `budget_reached` cannot continue."** When a session's spend cap pauses its work, an accepted budget update resumes it. Post the new cap to `/v1/sessions/$SESSION_ID`:

```json
{ "budget": { "type": "limit", "max_list_cost": { "amount": "4000", "currency": "USD" } } }
```

That amount is in cents, so it means $40.00, and it must be more than the list cost consumed so far.